**Q: I build usage reports from `ResultMessage.model_usage` in Python. As far as I remember it's just a loose dict of `Any`, and provider aliases make one model look like several. Is there anything better?**

That was the old typing. Version 0.2.126 of the Claude Agent SDK for Python changed `ResultMessage.model_usage` from `dict[str, Any]` to `dict[str, ModelUsage]`. `ModelUsage` was a new TypedDict that mirrored the shape used in the TypeScript SDK.

For the alias problem, it included `canonicalModel` and `provider` fields, meant for stable model identification across provider-specific aliases. Both fields are optional, so read them with `.get()`. Here `result` is a `ResultMessage`:

```python
for key, usage in result.model_usage.items():
    print(key, usage.get("canonicalModel"), usage.get("provider"))
```